Wind-turbine technicians at an energy company get their daily work orders from a lead agent built on Claude Managed Agents (beta). The developer set an inference geography on that lead agent's model months ago, and now wants to add two freshly created helpers, one for reading sensor logs and one for drafting parts lists. Neither helper has a geography set.

That combination is not allowed. In a multiagent session the lead agent is the coordinator, and the agents it can delegate to form its roster. An agent pins its inference geography with `model.inference_geo`, and those pins must be uniform across the team: the coordinator's pin and every roster member's pin must all hold the same value, or all be unset.

The developer can either give both helpers the same `model.inference_geo` value as the coordinator, or remove the pin from the coordinator. A mixed team gets a 400 validation error.